I just added the IP Legal plugin to Claude. How does it find out how my practice works?

Through a skill called `cold-start-interview`. It interviews you to learn your IP practice and then writes your practice profile. The skill is meant for first install, when the practice profile is missing or still contains placeholders, and it is also used for re-onboarding. Since you have just added the plugin, this is the place to begin. Later, if only one part of the profile needs changing, IP Legal has a separate `customize` skill that avoids repeating the whole interview.